**Pre-processing tool arguments before a Ruby tool runs**

Sometimes the arguments of a tool call need a processing step before the tool's main logic sees them. The Anthropic Ruby SDK gives tool classes a place for that step, ahead of `#call`: define `#parse` in your `Anthropic::BaseTool` subclass to override it. In this sketch, `GetWeatherInput` is the tool's `Anthropic::BaseModel` input schema, and the comment marks where the pre-processing goes.

```ruby
class GetWeather < Anthropic::BaseTool
  doc "Get the current weather in a given location"
  input_schema GetWeatherInput

  def parse(value)
    # pre-process the tool call arguments here
    value
  end

  def call(input) = ...
end
```